`deny` is how the Activity Feed labels a Claude Tag block entry, meaning a domain entry that blocks traffic. It's a value of the `action` field in the rule events `ccr_agent_proxy_rule_created` and `ccr_agent_proxy_rule_updated`, which describe the entry as it stands after the change. The field's other two values are `allow`, for an allow entry, and `require_approval`, for an entry that requires approval. Only Claude Enterprise organizations can use the Claude Tag API, which is in beta.